**Ktor and SLF4J dependencies of the Kotlin MCP weather server**

Three Ktor artifacts at version 3.2.3 and `slf4j-simple` at version 2.0.17 accompany the MCP Kotlin SDK in the Kotlin Model Context Protocol (MCP) weather server tutorial. They are declared in `build.gradle.kts`:

```kotlin
val ktorVersion = "3.2.3"
val slf4jVersion = "2.0.17"

dependencies {
    implementation("io.ktor:ktor-client-content-negotiation:$ktorVersion")
    implementation("io.ktor:ktor-serialization-kotlinx-json:$ktorVersion")
    implementation("io.ktor:ktor-client-cio:$ktorVersion")
    implementation("org.slf4j:slf4j-simple:$slf4jVersion")
}
```

The SDK itself, `io.modelcontextprotocol:kotlin-sdk`, goes in the same `dependencies` block.